**`code_challenge` and `code_challenge_method`**

`code_challenge` and `code_challenge_method` are the PKCE fields of the pushed authorization request, which starts a Linked billing approval (Claude Platform OAuth, beta). The challenge is derived from the code verifier, the random secret proving that your back end began the approval. In Python, take the verifier's SHA-256 digest, encode it as URL-safe base64, and strip the trailing `=`. The method is `S256`.

```python
import base64
import hashlib
import secrets

code_verifier = secrets.token_urlsafe(64)
digest = hashlib.sha256(code_verifier.encode()).digest()
pkce_fields = {
    "code_challenge": base64.urlsafe_b64encode(digest).rstrip(b"=").decode(),
    "code_challenge_method": "S256",
}
```